Because each port of a codebase to a new language is different, a published process can only be a place to begin. An engineer should work out the plan for the particular migration with Claude first, and commit only afterward. Anthropic gives this advice in the best practices of its own July 2026 Claude Code migration guide, which cautions readers against following that guide blindly.